# Meeting minutes: Claude API model upgrades before the new year

**Attendees:** backend lead, agents lead, product owner. **Date:** December 2, 2026.

**Item 1, summarizer service.** The backend lead reported that the service still named `claude-sonnet-4-5`. Anthropic retired Claude Sonnet 4.5 on the Claude API on November 30, 2026, so that ID and the dated `claude-sonnet-4-5-20250929` both returned errors. *Decision:* switch to Claude Sonnet 5.5, the recommended upgrade, today.

**Item 2, contract drafting service.** It ran on `claude-opus-4-5-20251101`. Claude Opus 4.5 (also addressed as `claude-opus-4-5`) was deprecated on November 23, 2026, and its Claude API retirement was scheduled for January 22, 2027. *Decision:* migrate to Claude Opus 5.5, the recommended replacement, before the holidays.

**Item 3, support chat.** Calls to `claude-opus-4-8` with `speed: "fast"` had failed since November 30, when fast mode was removed for Claude Opus 4.8. The model itself remained available. The group weighed two options:

- Move to Claude Opus 5.5 and keep `speed: "fast"`.
- Stay on Claude Opus 4.8 and clean up three places: remove `speed` from direct requests, update each Claude Managed Agents agent that sets `speed: "fast"`, and check the `speed` setting in the Claude Opus 4.8 fallback entry of any fast mode request that uses server-side fallback or the SDK middleware.

*Decision:* support chat moves to Claude Opus 5.5, which lets items 2 and 3 share one target model. Two background agents stay on Claude Opus 4.8 and get updated.

**Open question.** The product owner asked whether the retirement dates also held for workloads outside the Claude API. The backend lead will look them up under Model deprecations, which lists the dates for other platforms.